**AI Teammates, AI Studio, and Asana Dash Compared**

Asana, a work management platform offered through the Claude Marketplace, names three separate capabilities that are easy to confuse. The table summarizes how Asana's listing describes each.

| | AI Teammates | AI Studio | Asana Dash |
|---|---|---|---|
| What it is | Asana's AI agents | The place where AI automations are built | A feature that surfaces priorities |
| What it covers | Marketing, ops, and IT, in the prebuilt set | Intake, routing, approvals, and status updates | Meetings, emails, tasks, and conversations |
| Key point | 30+ come prebuilt and ready to go | No code is required | Users learn what needs their attention next |

AI Teammates are the agents that carry out work. The listing states that Claude powers them, which lets them reason through work with multiple steps inside a team's workflows. It also says that the prebuilt Teammates learn from the team's feedback, "so every workflow starts smarter than the last."

AI Studio is a building tool. Where the 30+ Teammates arrive already made, automations are something users construct in AI Studio, and they do so without writing code.

Asana Dash serves the individual who has to decide where to look next. It draws priorities from four places, namely meetings, emails, tasks, and conversations, and brings them to the surface.